**The tau2-bench `airline` domain: install requirements**

The `airline` domain of tau2-bench, Sierra's benchmark for agentic tool use, runs the smoke test of Anthropic's "Picking the Right Model" workshop on the base install alone. The workshop's τ-bench setup guide lists four optional extras that the smoke test does not require: `voice`, `knowledge`, `gym` and `experiments`. This matters when a package inside an unused extra blocks installation, since the guide's workaround is to delete that extra from the local `pyproject.toml`.